An application built on Claude Managed Agents might want to show users two things: that work is moving along, and what Claude is reasoning. One thinking-related session event helps with the first and not the second, because it is a progress signal that arrives without any of the thinking text. That event is `agent.thinking`, which suits a progress indicator but can't fill a panel meant to show Claude's reasoning.